**The Anthropic TypeScript SDK uses semantic versioning, so a minor bump can never break my code. Correct?**

Not quite. `@anthropic-ai/sdk` generally follows SemVer (semantic versioning) conventions, but three kinds of backward-incompatible change may arrive in a minor version:

1. The change affects static types only and leaves runtime behavior unbroken.
2. The change touches library internals that are technically public yet aren't intended or documented for external use.
3. The change isn't expected to impact the vast majority of users in practice.

A minor upgrade could therefore alter a type that your code depends on, or modify an undocumented internal that you imported. Anthropic does take backward compatibility seriously and aims for smooth upgrades.